Same-machine cross-session messaging in Claude Code, where Claude sends text to another of your sessions on the same computer, is available on every provider. That includes Amazon Bedrock, Claude Platform on AWS, Google Cloud's Agent Platform and Microsoft Foundry. It also works in sessions that run with feature-flag fetching turned off. On those four providers, and with flag fetching off, the feature requires Claude Code v2.1.248 or later.